**Right now my coordinator's roster is just `self`. Copies of a generalist feel wrong when one subtask is hunting race conditions and another is running tests. What's the next step?**

Add dedicated specialists. When the sub-tasks in a Claude Managed Agents multiagent session (beta) call for different skills, create a separate agent for each. Every specialist gets its own model, a narrow `system` prompt and only the tools its job needs. A concurrency reviewer on `claude-sonnet-5-6` might have just `read`, `glob` and `grep`, while a test writer has the web tools turned off. Then roster them by ID and leave `{"type": "self"}` in place. In the Python SDK, with `reviewer` and `test_writer` already created:

```python
"subagents": {"type": "enabled",
              "predefined_agents": [reviewer.id, test_writer.id, {"type": "self"}]},
```